**Reviewing a whole branch stack and reading unlabeled findings**

A code review finding in Claude Code that carries no label should be read as important. For that reason version 2.1.347 dropped the "Important" label, while labeling findings that concern security or your `REVIEW.md`. The same release narrowed the default scope for people who stack branches with Graphite or git-town: without a target, just the current branch gets reviewed. Both changes belong to the `/code-review` command, which takes in the entire stack when it is called like this:

```
/code-review origin/main...HEAD plus uncommitted changes
```